**Splitting system context across several text items**

System-level context for a running Claude Managed Agents (beta) session need not be a single block. One event can hold up to 1,000 text items and must hold at least one, so two separate instructions can be sent as two items:

```json
{
  "type": "system.message",
  "content": [
    {"type": "text", "text": "Answer as a code reviewer."},
    {"type": "text", "text": "Keep each reply brief."}
  ]
}
```

The items go in the `content` field of a `system.message` event, capitalized as `Content` for C# and Go. A supported model is required.